Employment counsel at a software company dislikes generic review templates that ignore how her team actually words its agreements and handles departures. Anthropic's employment-legal plugin, in the claude-for-legal repository, addresses that by learning from the team's real employment documents during its cold-start-interview setup.

From these seed documents Claude extracts five things: what got checked on past terminations, what high-risk flags look like in practice, the offer letter format and standard restrictive covenant language, the severance agreement format for the termination-review skill to match, and any patterns in what the team actually approves compared with what the policies say.

Those findings feed /termination-review and /hiring-review. As a result, both skills work from the company's house format, severance posture and high-risk patterns as they appear in actual documents rather than from a generic template. Their output remains a draft for attorney review.